**Design note: access that a rollback can reopen in self-hosted Claude Managed Agents**

Returning self-hosted Claude Managed Agents to its pre-upgrade release can undo access restrictions in several ways, and each has a different remedy.

*Grants.* Workload authorization grants have their own rollback rules. A rollback can lose the grants' credentials or revive access that you removed, so a deployment that uses grants should read those rules before continuing.

*Old configuration files.* A rollback runs on the files from before the upgrade, which don't reflect later restrictions. Four changes need repeating in them. Set `auth.issuers` to its current value so that one person can't pass as another. Take out any access that the new files disallow, for example a group's role or an allowed host. Update each credential that was replaced during or after the upgrade. Turn on the egress gateway if you enabled it after upgrading, because sandboxes regain their earlier network access without it.

*Limits that older releases ignore.* Releases 0.18.0 and earlier disregard an environment's own list of hosts and any changes to what a role may do. These limits have to be enforced outside the deployment's files, in your firewall or identity provider.

*Your own authorization service.* If you run one, releases 0.18.0 and earlier ask it about whole resources only and never about their parts. Take a memory store as the resource: a rule that denies just one part of the store is never consulted for that part. Where your rules deny only a part, deny the whole resource, and make that change before you roll back.